**I got a response with no content blocks while an async tool call was running. The Claude API accepts it in history, so can I store it like any other?**

Leave it out. With async tools, the response that ends Claude's turn can be empty, meaning its `content` has no blocks. A loop that appends every response to `messages` needs an explicit check that skips this one.

You're right that nothing gets rejected: the API accepts an empty response in `messages` with the late result (the running call's eventual output) after it. The risk is in what follows, because Claude might then call `wait` and not report the result. Separate rules cover sending a result after an omitted response, and a late output must not be joined to the call's first running result.